Review season is coming, and a people operations lead dreads the long multi-part form that employees put off until the deadline. She wants to hear how another company made the process shorter and more guided.

Anthropic's April 9, 2026 post offers Jamf as an example. According to Anthropic, Jamf used Claude Cowork to turn a seven-facet performance review into a 45-minute guided self-evaluation. Jamf then built similar workflows for two other processes: vendor reviews and incident response. For the people operations lead, the useful detail is that a review with seven facets became one guided session of 45 minutes, and that Jamf went on to reuse that kind of Claude Cowork workflow outside performance management.